The status page of a video-subtitling service marks a job "crashed" whenever a tool error shows up in its agent's session. One job gets that label after the agent tried a destructive shell command, although the session is still going.

Nothing crashed. The service uses Claude Managed Agents with the `auto` permission policy, in which the server evaluates each tool call. When it evaluates a call as high-risk, the tool does not run. The agent receives an error tool result with `is_error: true` and the text `Permission to use {tool_name} has been denied.` The session keeps running afterwards.

The status page can recognise the case from the tool-use event:

```json
"evaluated_permission": "deny",
"evaluation": {
  "type": "auto",
  "evaluated_permission": { "type": "deny", "reason_code": "high_risk" }
}
```

It should log a blocked action and keep following the session. The client cannot override the denial; a `user.tool_confirmation` for that event returns a 400.